Transcript-driven prompt cleanup, performed on an already frozen model, rescued a cheap configuration in one measured migration of a Claude-powered app. The mid-tier model at low effort scored 0.64 under the dated prompt and 0.98 after the cleanup, which happened in round 3. Whether the lighter mechanical prompt audit, done before the model × effort grid is searched, recovers such cells alone is untested. An earlier program suggests it closes much of the gap, but that evidence is suggestive and was not measured for this re-probe.